**My understanding is that once a chat snapshot is shared with our whole organization in Claude, it stays available even if the author leaves. Is that right?**

That isn't how it works. When a user is removed from a Claude Team or Enterprise organization, remaining members can no longer access that user's chats, and this applies to chat snapshots that were shared with the organization.

Shared projects behave differently, which may be where the assumption comes from: a project shared with the entire organization appears under the "Team" tab after its owner is removed. Shared chats get no such treatment. The removed user's data is still included in data exports run by your organization's Primary Owner.